A web search assistant that summarizes quantum error correction breakthroughs on `claude-opus-5-6` can accumulate both thinking blocks and search results. One way to bound them is to preserve thinking from only the last 2 assistant turns (the current turn counts) and, after the prompt passes 50,000 input tokens, to preserve only the 5 newest tool uses. Claude API context editing, a beta feature, expresses those limits in the Python arguments below, thinking strategy first as required, which are passed to `client.beta.messages.create`.

```python
betas=["context-management-2025-06-27"],
context_management={"edits": [
    {"type": "clear_thinking_20251015",
     "keep": {"type": "thinking_turns", "value": 2}},
    {"type": "clear_tool_uses_20250919",
     "trigger": {"type": "input_tokens", "value": 50000},
     "keep": {"type": "tool_uses", "value": 5}},
]},
```